**Asked to identify the same Google Cloud project twice**

Connecting a bucket for Enterprise Frontier Safeguards (EFS, in beta) in the Claude Console takes two different identifiers for one project. The values entered first are locked by **Continue**, short of deleting and reconnecting the storage destination: a new bucket name, the region (`us-east5` or another you select) and the project's number. Next you select **Terraform**, save `customer-bucket-setup-gcs.tf` in an empty folder, and run in it the two `terraform` commands that **Connect storage** fills in for you. That download step asks for the project's ID.